Asking students "Which expression matches the picture?" allows a reversed factor order to count as correct too. Asking instead "Which expression shows the number of groups times the size of each group?" names the property the correct answer rests on and closes that gap without removing the wrong-answer choice. The pair of questions illustrates the first repair for an item with more than one defensible answer in Gate A of k12-check-for-understanding, a skill in Anthropic's GitHub repository anthropics/k12-teacher-skills.